**Decision guide: reacting to each outcome evaluation result**

An outcome in Claude Managed Agents (beta) is a target result that a grader evaluates against a rubric. Every evaluation cycle finishes with a `span.outcome_evaluation_end` event, and its `result` field takes one of five values.

| `result` | What the session does |
| --- | --- |
| `satisfied` | Moves to `idle` |
| `needs_revision` | The agent begins another iteration cycle |
| `max_iterations_reached` | Takes one last acknowledgment turn, then moves to `idle` |
| `failed` | Moves to `idle` |
| `interrupted` | Reports that the session was interrupted with an outcome active |

**With `satisfied`,** the artifact meets the rubric and the loop is over.

**With `needs_revision`,** keep listening. The grader's feedback goes back to the agent without any action from you.

**With `max_iterations_reached`,** expect one more agent turn before `idle`, but do not wait for another grade. No further evaluation runs, so the `explanation` on this event is the last grader feedback for the outcome.

**With `failed`,** look at your inputs. This value is returned when the rubric does not apply to the deliverables. A description and a rubric that contradict each other are one example, so compare the two before defining the outcome again.

**With `interrupted`,** work on the outcome has been paused, which is what a `user.interrupt` event causes, and a new outcome can be started. This end event is sent even when grading had not begun, and in that case `outcome_evaluation_start_id` is an empty string.

After the final evaluation there are two ways forward: converse with the session normally, or give it a new outcome through `user.define_outcome`. Either way, the prior outcome's history stays in the session.